An output style in Claude Code is a set of instructions that sets Claude's role, tone, and response format. It applies to every response in a session. Claude Code has a Default style and includes four built-in styles besides it: Proactive, Concise, Explanatory, and Learning. Users are not limited to that list, because Claude Code also accepts custom output styles, in which a user writes their own instructions.